**Q: Is there a starting point for running a Zoom meeting bot on a Linux server with no display?**

For headless Linux bots, the Zoom plugin's bot-authentication reference points to the official sample `zoom/meetingsdk-headless-linux-sample`. Clone it with `git clone git@github.com:zoom/meetingsdk-headless-linux-sample.git`, fill in `sample.config.toml`, and start it with `docker compose up`.

The `[credentials]` block takes `client_id` and `client_secret`. Under `[meeting]`, give either a `join_url` or a `meeting_id` with a `password`. Two tokens are optional: `zak_token` (Zoom Access Key) for authenticated joins and `obf_token` (On-Behalf-Of) for external meetings.

```toml
[credentials]
client_id = "YOUR_CLIENT_ID"
client_secret = "YOUR_CLIENT_SECRET"

[meeting]
join_url = "https://zoom.us/j/123456789?pwd=xxx"
# OR
meeting_id = 123456789
password = "abc123"

# Optional tokens
zak_token = "..."   # For authenticated joins
obf_token = "..."   # For external meetings
```